Telling the variants of a union apart works the same in v12 and v13 of the Claude API C# SDK: call the union's `TryPick*`, `Switch`, or `Match` method. Reading a required one-value property directly is different under v13 (API version `2026-10-21`). The v12 test `message.Type.Value() == BetaManagedAgentsAgentMessageEventType.AgentMessage` relied on a beta enum that is gone, so the value is fetched as text with `GetString()`:

```csharp
if (message.Type.GetString() == "agent.message") { }
```